A workspace for customers without Enterprise Frontier Safeguards (EFS) is an optional part of setup for a company offering EFS on Claude Platform. Create it before serving a customer who isn't eligible for EFS, with EFS off and Human Review on. Human Review is an Anthropic team's review of safety monitoring findings. In this workspace, models that require 30-day data retention need the **Anthropic managed** card, the Claude Console's option for storage that Anthropic runs.